A data analyst has found the Backdrop plugin, made by BasaltLabs, in the Claude marketplace, and he asks a colleague how a picture from its collection actually ends up on his screen. He expected some kind of settings menu.

His colleague explains that it works through commands. Backdrop keeps an open gallery of animated backgrounds for Claude Desktop, and each background has its own command. He picks the one he wants from the gallery and pastes that background's command. Once he has done so, the animated background moves behind his chat. The place where it appears is the Code tab of Claude Desktop, so that is where he should look for it after pasting the command.